**Q: In Go, how can I see a tunnel's token, and how do I rotate it? I figured viewing it would be a GET somewhere in the Anthropic SDK.**

Revealing a token is a POST request, and so is rotating it. The Anthropic Go SDK gives each action its own beta method on the Tunnels service. `client.Beta.Tunnels.RevealToken` calls POST /v1/tunnels/{tunnel_id}/reveal_token, and `client.Beta.Tunnels.RotateToken` calls POST /v1/tunnels/{tunnel_id}/rotate_token.

```go
var body anthropic.BetaTunnelRevealTokenParams
token, err := client.Beta.Tunnels.RevealToken(ctx, tunnelID, body)

var params anthropic.BetaTunnelRotateTokenParams
token, err = client.Beta.Tunnels.RotateToken(ctx, tunnelID, params)
```

Each one takes the context, the tunnel ID and a params type named after the method. The result in both cases is `*anthropic.BetaTunnelToken`, a separate type from the `*anthropic.BetaTunnel` that represents the tunnel itself, plus an error.